Impersonation is the risk when a self-hosted Claude Managed Agents server sends a model gateway a Microsoft Entra ID token meant for some other resource: the gateway's operator could act as the server there. To avoid it, request tokens only for the gateway's own app registration. Take that registration's application ID URI or application ID, add `/.default`, and set the result as `azure.scope` under `supplier: azure`.

```yaml
inference:
  credentials:
    supplier: azure
    azure: { scope: "api://11111111-2222-3333-4444-555555555555/.default" }
```